One event can be sent successfully to a Claude Managed Agents session and then be missing from the event list. This happens when every thread is paused at the session budget's cap: the platform accepts the event, disregards it, and leaves the session as it was, still waiting for the budget to be raised or removed. The event treated this way is `user.interrupt`.